Steps 2 and 3 of the Zoom plugin's WebSockets runbook cover the subscription and the connection. In this partner-built Claude plugin from the anthropics/knowledge-work-plugins repository, step 2 confirms that the Zoom event subscription was created with the WebSockets delivery type and that the required event types were selected and saved. Step 3 tells the client to use the exact WebSocket URL from the Zoom subscription config and to attach the access token as the protocol or headers require.